**Worked example: two developers ask for help with the Claude API**

Dana Ortiz and Sam Lee both build on the Claude API, and each has a question for Anthropic's Support team. They start from different screens, so they take different routes.

Dana is working in her Claude Console account when the question comes up. She doesn't have to leave the Console to ask it. Her initials appear in the lower left corner of the account. She clicks them and then chooses "Get help," the Console option for reaching Support.

Sam is reading an article in the Claude Help Center, Anthropic's collection of help articles, and decides that he wants to write to Support. He has no need to switch to the Console. A message icon sits in the bottom right of the Help Center, and clicking it puts him in contact with the Support team.

| Developer | Starting point | Corner | What to click |
|---|---|---|---|
| Dana | Claude Console account | Lower left | Initials, then "Get help" |
| Sam | Claude Help Center | Bottom right | Message icon |

Between them, Dana and Sam have used both of the ways that a Claude API user can reach the Support team: "Get help" in the Console and the message icon in the Help Center. For support and assistance with the API in general, the number of main resources that Anthropic currently keeps up for its API users is three.